Which field failed decides who resolves one particular check when you attach an Amazon S3 bucket to a workspace as External Storage, using the Admin API under the Enterprise Frontier Safeguards beta. For `transcripts_storage`, contact your Anthropic account team; for `safeguards_storage`, apply the fix used at the activate step. Setups whose IAM roles have fixed names may also see this failure at attach because another organization has used the AWS account. The `check` value is `already_registered`.